Anthropic's first-party (1P) API can be used with protected health information (PHI) only after two steps. First, the organization's Primary Owner signs a Business Associate Agreement (BAA). Then the Primary Owner reaches out to the organization's Anthropic contact or to Anthropic's Sales team to have this use turned on. Even then, not all API features are covered under the BAA. Anthropic's Implementation Guide holds the full list of eligible and non-eligible features.